**Q: What does `rewindFiles()` do with a file whose backup failed? I show users a dry-run preview before rewinding and want the numbers to be honest. This is the Claude Agent SDK for TypeScript.**

It leaves that file alone. Version 0.3.347 of the Claude Agent SDK for TypeScript changed `rewindFiles()` to leave a file whose backup failed, and files created since, as they are. Both kinds count in `skippedLinks`, and neither counts in a dry run's `filesChanged`.

The same version added `skippedForFailedBackup` to the result: the number of files left alone because a backup had failed. It is returned on dry runs too, so your preview can show it next to `filesChanged`.